Eight ideas sit on a whiteboard for speeding up an insurance-claim triage agent built on the Claude API. The team has been trying them one afternoon at a time and comparing each result with last week's numbers.

That comparison is unreliable, because latency varies with traffic load and time of day. The claude-api skill's `latency-optimize` workflow includes a search procedure, kept in its own reference file, for weighing many candidate latency changes against each other on an eval.

A candidate counts as a win only when the project's eval shows that quality held and a measurement shows the wait fell on this workload. Each change is timed beside the current setup in the same run, on the same tasks, from the same client. A difference inside the noise is reported as "can't tell". An unattended search is allowed, and a budget the team names covers every run inside it and nothing beyond.